`workspace_ids`, the set of workspace IDs inside `workspaces.include` or `workspaces.exclude` on the `anthropic_telemetry_destination` resource of the Anthropic Terraform provider, has a rule for archived workspaces. An archived workspace can't be added to the list. One that is already on the list is allowed to stay there. However, a replacement of the OpenTelemetry destination fails until you remove that archived workspace from the Terraform configuration.